**My test expects a failure for a foreign thinking block, but the call passes**

*I wrote a test that sends a Claude Sonnet 5.5 thinking block made under a different, unlinked account. I assert that it fails. It never does. Is the account rule not enforced?*

It is enforced, only not through an error. Under the September 28, 2026 release, thinking blocks from Claude Sonnet 5.5 worked only in the account that produced them or in a linked one. When another account sent such a block, the API dropped it before the model saw it, and the request succeeded. A successful call therefore does not show that the block reached the model, and your assertion should change. Blocks from earlier models weren't subject to this.